**Pre-launch checklist: credentials in a Python webhook receiver for a self-hosted sandbox**

Three credentials and one identifier pass through a Python service that wakes a Claude Managed Agents self-hosted worker on a webhook. A self-hosted worker executes a session's tools on your infrastructure after claiming a work item from Anthropic's queue. Confirm each of the following before the service goes live.

1. **Environment key.** `ANTHROPIC_ENVIRONMENT_KEY` is set, and the code passes it to the async client as `auth_token`.
2. **Environment ID.** `ANTHROPIC_ENVIRONMENT_ID` is set.
3. **Webhook signing key.** `ANTHROPIC_WEBHOOK_SIGNING_KEY` is present in the process environment. The client reads it from there for `client.beta.webhooks.unwrap()`, so it does not appear in the constructor call.

```python
environment_key = os.environ["ANTHROPIC_ENVIRONMENT_KEY"]
environment_id = os.environ["ANTHROPIC_ENVIRONMENT_ID"]
client = anthropic.AsyncAnthropic(auth_token=environment_key)
```

4. **Verification before action.** The handler unwraps the raw body, answers `{"status": "ignored"}` for anything other than `session.status_run_started`, and otherwise starts the queue-draining coroutine `drain()` in the background.

```python
event = client.beta.webhooks.unwrap(raw.decode(), headers=headers)
if event.data.type != "session.status_run_started":
    return {"status": "ignored"}
asyncio.create_task(drain())
return {"status": "accepted"}
```

5. **Work secret.** This credential arrives on each claimed work item as `work.secret`. The drain forwards it on every `handle_item()` call as `work_secret`:

```python
await client.beta.environments.work.worker(workdir="/workspace").handle_item(
    work_id=work.id,
    environment_id=environment_id,
    session_id=work.data.id,
    environment_key=environment_key,
    work_secret=work.secret,
)
```

The secret is what lets the worker mount the memory stores attached to a session. When it is left out, sessions with memory stores fail at claim time. The same argument is spelled `workSecret: work.secret` in the TypeScript SDK and `WorkSecret: item.Secret` in the Go SDK.